**I can't find any fallback credit on refusals from Claude Haiku 5.5. Am I doing something wrong, or is it a bug?**

Neither. A refusal from Claude Haiku 5.5 has no fallback credit, so there is nothing to find. For background, a refusal is a Claude API response with `stop_reason` set to `refusal`, returned when a safety classifier declines the request. When you write your own code to resend a refused request to another model, fallback credit is what you otherwise redeem to avoid paying for a second cache write. With Haiku 5.5 as the model that refused, your retry can't count on that saving. You can still retry with your own code or with client-side fallback (beta, in the SDK); server-side fallback doesn't work for Haiku 5.5.